Alice runs communications for a small theatre and would like Claude to handle browser chores for her, but she wants to see every message before it goes out under her name.

In Claude in Chrome, the extension that lets Claude click and type on websites, an approval request before such steps is not guaranteed. Whether Claude asks before clicking "send," "publish," "post," "submit," or similar action buttons depends on her request and her permission mode. These actions include sending emails, posting to social media, submitting forms, and messaging others on her behalf.

To review them first, Alice says so in her prompt, for example "Show me each email before you send it." She should also consider switching her permission mode to Manually approve. In the classic side panel, that mode is called Ask before acting.